**Claude Code says "Could not load the default credentials", but I already ran `gcloud auth login`. Shouldn't that have covered it?**

That command only signs in the gcloud CLI itself. Claude Code on Google Cloud's Agent Platform (formerly Vertex AI, the Google managed Claude service) relies on Application Default Credentials, which are a separate sign-in. Set them up with:

```bash
gcloud auth application-default login
```

These are the Google Cloud credentials Claude Code presents when calling Claude through your project, and each person sets them up for their own account. The same fix applies if you initialized the CLI with `gcloud init`.